The playlist builder at a community radio station prints "Finished" the moment its agent stops working, even when the agent has only paused to get track lengths from the station's own lookup function.

A Claude Managed Agents session emits `session.status_idle` in both situations, and `stop_reason.type` tells them apart. Anthropic's Python reference loop (Python 3.11+, `anthropic` 2.19.0+) treats `requires_action` as a turn still in progress and goes on answering calls. Every other stop reason sets its `done` flag and empties the pending `calls`.

```python
case "session.status_idle":
    done = event.stop_reason.type != "requires_action"
    if done:
        calls.clear()
case "session.status_running" | "user.message" | "user.define_outcome":
    done = False
```

The flag can flip back: a subsequent `session.status_running`, `user.message` or `user.define_outcome` event marks the turn as not done. That matters when history is replayed, where earlier turns ended before the current one began. Send the `user.message` before starting the loop, or it exits at once.